**Q: New to this. I see several "provider" classes for machine-to-machine auth in the MCP SDKs. Which one do I pick?**

Choose by the credential you hold and the language you write in. The official MCP SDKs have one client credentials provider per credential format:

| Credential | TypeScript | Python |
|---|---|---|
| Client secret | `ClientCredentialsProvider` | `ClientCredentialsOAuthProvider` |
| JWT private key | `PrivateKeyJwtProvider` | `PrivateKeyJWTOAuthProvider` |

A client secret is sent with your client ID to the authorization server, which suits simpler deployments. With a private key, the client signs a JWT assertion as proof of identity. JWT assertions are the recommended format: they are short-lived and the signing key is never transmitted, whereas a secret is long-lived and, if leaked, lets an attacker authenticate as your application until it is rotated.